Checking the text of an ad against Meta's advertising standards is one task, and breaking down a video ad is another. Both appear among the capabilities listed for Hermoso Ad Research, a read-only plugin in the Claude marketplace. An AI model that Hermoso AI operates writes the policy verdict for the first task and the video breakdown for the second.